UpdateSession and UpdateAgent change agent settings at different scopes in the Claude Managed Agents beta. UpdateSession (`POST /v1/sessions/{session_id}`) can alter `agent.tools` or `agent.mcp_servers`, the tools and MCP servers of the session's agent, but only while the session is `idle`. The result is a session-local override, confined to that one session. UpdateAgent (`POST /v1/agents/{agent_id}`) is the call that modifies the saved agent configuration itself. Both are `POST` requests that need the header `anthropic-beta: managed-agents-2026-04-01`.